A procurement lead at a consumer goods company receives a request from the brand team for an AI tool that makes videos, images, and ads. Her company has already made a commitment to Anthropic, and she wants to know whether the new purchase can count against it.

For Higgsfield AI, it can. Higgsfield is an AI creative production platform, powered by Claude, and it is available through the Claude Marketplace. Its listing states the condition directly: "If you have an existing Anthropic commitment, you can apply it here." Because her company has such a commitment, she can apply it to buying Higgsfield AI. The listing also gives the next step, which is to contact the team to find the right path for the organization.